**Briefing: reference areas and named tasks in freee-api-skill**

The freee plugin for Claude is built around operating the freee API via MCP. It gives Claude API references and task recipes, including a detailed API reference and a guide to calling the API with freee-mcp. Its skill, freee-api-skill, describes its coverage in two different ways, and the two lists answer different questions.

The first list names product areas, the parts of freee for which the skill holds detailed API references and usage guides. Accounting, invoicing, sales, fixed assets, receivables management and tax filing are on it. So are HR and labor, man-hour management, personnel evaluation, employee master and outsourcing (contractor) management. IT management, accounts, surveys, business opening and Sign (electronic contracts) complete the set.

The second list names tasks, the concrete jobs that someone does in freee. It includes expense reimbursement, registering transactions, clocking attendance, pay slips, quotations, trial balances, journal entries, managing employees, registering man-hours and managing sales.

| | Product areas | Tasks |
|---|---|---|
| What is named | Parts of freee with API references and usage guides | Jobs performed in freee |
| Examples | accounting, invoicing, fixed assets, Sign | journal entries, quotations, pay slips |

Someone checking whether a part of freee is documented in freee-api-skill looks at the area list. Someone checking whether a job such as a trial balance or an expense reimbursement is named looks at the task list.